# Decision Guide: Finding the Lesson to Differentiate

Before Anthropic's `k12-lesson-differentiation` skill tiers a social studies lesson, its social studies reference has Claude work out where the original lesson is. Four scenarios are defined.

**Was a lesson produced or discussed earlier in the conversation? (Scenario A)** Claude is told to use it directly and not to ask the teacher to share it again.

**Did the teacher upload a file? (Scenario B)** The file is read first. Claude then confirms grade level, subject (history, civics, geography or economics), standard, learning objective and lesson structure. If a standard code reveals the state, Claude stores it without asking: TEKS 113.xx points to Texas, California HSS/CCSS to California, and MA Curriculum Framework to Massachusetts.

**Did the teacher give a URL? (Scenario B2)** Claude fetches and reads the page, then makes the same confirmations. A failed fetch or unusable content must be reported clearly, with a request to paste the text or upload the file; silently fabricating a lesson is forbidden. The fetch finishes Step 1 only. Skipping Step 2 (Ground in standards) afterward is rated the same critical failure as skipping it for an upload.

**Is there no lesson at all? (Scenario C)** Claude asks before proceeding, adding a question about the state if that is also unknown:

> "Happy to differentiate. Do you have a specific lesson in mind? You can paste it, share a file, or tell me the grade + topic + standard and I'll work from that."

The state matters in every branch because social studies standards differ by state. A framework such as the California HSS Framework, Texas TEKS or New York Passport to Social Studies serves as the primary content scope reference, and Claude asks for the state only when it is neither named nor inferable.